Should an agent's definition be written into application code or kept as a file? For Claude Managed Agents, Anthropic recommends files, tracked in version control, for agents and environments alike. SDK calls that create these resources, such as those in the PHP SDK, are meant for projects that must provision programmatically. With the file-based approach, the step that brings the platform in line with the files is a sync, performed by the Anthropic CLI command `ant apply`.